**Do I need to buy an Anthropic API key if my company already runs everything on AWS?**

No. Claude in Amazon Bedrock lets you call Claude from your own AWS account, so you don't need an Anthropic API key at all. You authenticate with your AWS sign-in, and the usage goes on your AWS bill.

In practice, you sign in from a terminal with the AWS CLI as a role, which is a set of permissions in an AWS account. A short Python file using Anthropic's SDK is then enough to get a first reply from Claude. Because the charges land on your AWS bill, confirm that you're signed in to the right account before you send requests.